On-call Assistant is a Ramp internal tool that has always run on Claude Code. Staff Software Engineer Austin Ray described it as essentially an AI SRE (site reliability engineer) that root-causes incidents and puts up PRs with fixes. In Anthropic's "Office Hours with Boris Cherny" interview, he said Ramp took what works well locally, proved it out there, and built up the skills, MCPs and prompts that make it run well on incidents. Ramp then packaged the result to run in a container with safeguards and guardrails.